**Helm objects to a replica count that it didn't set**

A weather-alert service runs its agent servers on Kubernetes. During a storm, a teammate raised the number of server copies outside Helm. A week later the upgrade stops with a conflict on `.spec.replicas`.

For self-hosted Claude Managed Agents, that conflict has a specific meaning: something other than Helm last changed the number of replicas, the running copies of the server.

Before acting, read the conflict message and see which fields it lists. If `.spec.replicas` is the only field in conflict, run the same command again with this flag added:

```bash
--force-conflicts
```

The advice holds only under that condition, so a message that lists further fields is a different case. Here the engineer confirms that `.spec.replicas` stands alone, appends `--force-conflicts` to the unchanged Helm command, and reruns it.